**Q: Verisk XactRestore plugin for Claude: it runs on Xactware pricing data, right?**

Yes. The Claude marketplace listing for Verisk XactRestore says the plugin is "Powered by Xactware's pricing and material data." Note that the phrase covers two kinds of data, pricing and materials. The plugin connects Claude to Verisk's XactRestore so that restoration and remodeling professionals can build and refine estimates by describing the work, and surfacing pricing details is one of the things the listing says Claude can do there. One of the plugin's tools has pricing in its name: `GetConstructionLineItemPricing`.